**Q: Before I code the step that provisions a workspace for a client with their own GCS bucket, what credential and inputs should I have ready?**

For an Enterprise Frontier Safeguards (EFS) workspace on Claude Platform, the Admin API create request must use a credential that can attach storage. The credential for customer onboarding calls isn't the one to use. Gather these values:

- `user_profile_id`: the customer's user profile ID, which links the workspace to them
- `safeguards_storage` and `transcripts_storage`: the bucket that you registered, set in both
- `external_key_id`: the customer's key, only if you registered one

The same fields apply to Google Cloud Storage and Amazon S3 buckets. A `baa_confirmation_required` response means that the workspace must be created in the Claude Console.